`mount_path` is an optional field on the `github_repository` and `file` entries in a Claude Managed Agents deployment's `resources` (beta API). It sets where the resource appears in each session's container. Without it, a `github_repository` resource, defined by `url` and an optional `checkout`, mounts at `/workspace/<repo-name>`. A `file` resource, identified by the `file_id` of a previously uploaded file, mounts at `/mnt/session/uploads/<file_id>`. This entry overrides the repository default:

```json
{
  "type": "github_repository",
  "url": "https://github.com/example-org/reports",
  "checkout": { "type": "branch", "name": "main" },
  "mount_path": "/workspace/app"
}
```